A product manager at an online shop wants to show colleagues a Claude-powered help desk in a few layouts, including one with nothing but the conversation window. He has cloned the Customer Support Agent from anthropics/claude-quickstarts, a support system with access to a knowledge base.

CLAUDE.md, the repository's development guide, lists the commands. He installs dependencies, then starts the development server in the layout he wants:

```bash
npm install
npm run dev
npm run dev:left
npm run dev:right
npm run dev:chat
```

`npm run dev` gives the full UI, `dev:left` the left-sidebar variant, `dev:right` the right-sidebar variant, and `dev:chat` chat only. If he edits the code, `npm run lint` lints it and `npm run build` builds the full UI. The build variants are listed in package.json.